# Glossary: scope and lifecycle terms for Managed Agents on Google Cloud

These entries apply to Claude Managed Agents, which is in beta, on Claude Models on Google Cloud (Anthropic managed).

**Google Cloud IAM.** The system that controls access on this platform. Removing someone's access through it does not stop a session that is already running, and it does not stop a scheduled deployment.

**IAM role.** A grant of access that applies to every workspace in the Google Cloud project. A role granted with one workload in mind also covers the project's other workspaces.

**Workspace.** A subdivision within the project. Because a role spans all of them, two workspaces in one project do not keep different trust levels apart.

**Google Cloud project.** The boundary to use between trust levels. Workloads that differ in trust go in different projects, and so do their vaults.

**Vault.** A store of credentials for agents to use. A vault with a different trust level belongs in a separate project, and a second workspace in the same project is not a substitute.

**`user.interrupt`.** The event that stops the model response in a running session immediately. A running tool call can complete first.

**`idle`.** The state that a session enters after an interrupt, unless a workflow run keeps it `running`. An idle session resumes on your next message.

**Workflow run.** A run that the agent has open in a session. An interrupt ends none of them, so also send a `user.message` that asks the agent to stop them.

**Archive and delete (session).** Archiving keeps the history and blocks new events. Deleting permanently removes the record, events and sandbox. A running session accepts neither operation, so wait for `idle` first.